**Q: Okay, I get that Claude on Amazon Bedrock can be told to halt at a certain string, but the counting demos feel like toys. When would I really want this?**

Stop sequences, the list of strings that make Claude end its response as soon as it generates one, are particularly useful in three situations. One is controlling the length of responses, since output is truncated at the point you pick. Another is stopping at natural breakpoints in structured output. The third is preventing Claude from continuing past a specific marker or delimiter. In all three, Claude returns what it generated up to that point, and the stop sequence itself is not included. With `client.converse` in Python, the list goes in `stopSequences` inside `inferenceConfig`.